# Worked example: one developer, an API key, and a changing Claude Code policy

Priya's organization uses server-managed settings, the central Claude Code configuration available on Claude for Teams and Claude for Enterprise. Her interactive terminal sessions fetch those settings with an API key.

**Monday.** The administrator delivers a `statusLine` setting and a hook. Only sessions using a saved Team or Enterprise claude.ai login can skip the security approval dialog (v2.1.315 or later, subject to organization checks), so Priya's API-key session asks her first. Fetching with `CLAUDE_CODE_OAUTH_TOKEN` or a Claude apps gateway sign-in would ask too. Both items need her consent: `statusLine` executes a shell command, as `apiKeyHelper` and `otelHeadersHelper` do, and every hook definition requires approval. She rejects them, and Claude Code exits.

**Tuesday.** She starts again and accepts. For an API key, as for `CLAUDE_CODE_OAUTH_TOKEN`, Claude Code keeps one approval for the delivered settings alongside their cached copy.

**Wednesday.** The policy gains `sandbox.socatPath`. Like `sandbox.bwrapPath` and `sandbox.ripgrep`, this key names an executable that Claude Code will run, so it needs approval. The settings requiring approval have changed, and the dialog reappears.

**Thursday.** A proxy variable is added to the delivered `env` block. Proxy and base-URL variables are among the custom environment variables that need consent, so she is asked once more.

**Friday.** The policy is unchanged, but Priya runs:

```
claude auth logout
```

That command, like `/logout`, deletes the cached settings where her approval was kept. The dialog comes back afterward.